**I'm new to this. My monitoring tool sends alert details when it fires my Claude Code scheduled task, the run starts fine, and then it does nothing about the alert. What did I miss?**

Check whether your saved prompt mentions the payload. A cloud scheduled task in Claude Code (research preview, formerly called a routine) gets the `text` from a `/fire` request inside a `<routine-fire-payload>` block labeled as untrusted data. Unless the task's prompt opts in to acting on that block, the task handles the text as inert context.

To opt in, edit the saved prompt so that it refers to the payload explicitly, for example:

```text
Investigate the alert described in the routine-fire-payload block
```

That reference in the task's own prompt is what directs it to work on the text your monitoring tool sends.